# How to Fill In the Evals Part of the single-agent-loop-kit Plan

In Anthropic's single-agent-loop-kit, every change from a multi-agent system toward one agent loop is scored on the same eval before and after. The Evals part of `skill/templates/PLAN.md` records that groundwork and is completed during step 1.

1. **List the evals.** Give each one a row stating what it measures and what to do with it.
2. **Name the main metric**, then write down any gaps you noticed.
3. **Record the chains with no task.** This list comes from `chain_coverage.py`.
4. **Complete the break map.** For each kind of break, write which eval tasks would notice it. An entry of "none" is a gap to raise, and the third column holds the gap and the task to add.

```markdown
| What could break | Tasks that would notice | Gap, and the task to add |
| --- | --- | --- |
| Dropped handoff | | |
| Lost rule | | |
| Shortcut | | |
| Wrong pick | | |
| Unwanted write | | |
| Lost thread | | |
| Unhappy path | | |
```

5. **Write down the baseline**, under the variant name `baseline`. Five measurements are asked for: tasks complete, latency per task, tokens per task, model calls per task, and how far the score moved between reps (repeated runs).
6. **Tick the status box.** The plan's second checkbox, "Main eval agreed and baseline measured", marks the end of step 1. The first, for verdicts agreed with the person, marks the end of step 0.

A new session resumes at the first unticked status box and only then turns to the first unticked item in the worklist, so an unticked second box sends it back to this work.